Rewriting a PHP billing-and-accounts module in Go, a developer of a WAF-tuning service on Claude Platform on AWS can't find the Go counterpart of the method that produces a customer's Anthropic portal link. Searching for "Create" turns up nothing, because Go names it with `New`.

The method creates a Verification Portal enrollment link for a user profile, so the end customer can connect it to their Anthropic organization. On Claude Platform on AWS it corresponds to `POST /v1/user_profiles/{id}/enrollment_url`, sent with the `anthropic-beta: user-profiles-2026-08-18` header and no body. It is in the beta namespace of each SDK:

| SDK | Method |
|---|---|
| Go | `client.Beta.UserProfiles.NewEnrollmentURL()` |
| PHP | `$client->beta->userProfiles->createEnrollmentURL()` |
| C# | `client.Beta.UserProfiles.CreateEnrollmentUrl()` |
| Java | `client.beta().userProfiles().createEnrollmentUrl()` |
| Rust | `client.beta().user_profiles().create_enrollment_url()` |

Capitalization differs too: Go and PHP write `URL`, while C# and Java write `Url`.